**Trial run with a real Claude Tag channel: import it, experiment, then destroy the resource. Safe?**

The channel was set up in Claude Tag months before we adopted Terraform, and people rely on it.

Don't finish the experiment that way. Destroying an `anthropic_beta_claude_tag_slack_channel` resource removes the Slack channel from Claude Tag even if Terraform didn't set it up. The channel loses its settings, sessions, memory, and other Claude Tag data, and nothing can undo that. To end the trial with the channel still in Claude Tag, replace its resource block with a `removed` block that sets `destroy = false` and run `terraform apply`. Anthropic's provider uses the Claude Tag API here, which is in beta and restricted to Claude Enterprise organizations.